While creating an Admin API key in Claude Console, for example to call the Compliance API, an admin may notice that the top-level organization is missing and only the Claude Console organizations linked under it are visible. Nothing is misconfigured. The missing entity exists to centralize identity for the linked organizations and runs no workloads, and Claude Console never displays it. That entity is the Claude Enterprise parent organization.